"Eligible (restrictions apply to Covered Models)" is the zero data retention, or ZDR, status that Claude Platform gives to streaming tool input without server-side buffering or JSON validation. The parenthesis is part of the status, so the eligibility is not unconditional: Covered Models come with restrictions. The feature that holds this status is the one turned on per tool with the `eager_input_streaming` field, known as fine-grained tool streaming.